**`evaluated_permission` of `None` on a custom tool call (Managed Agents, Rust SDK)**

`None` in the `evaluated_permission` field of an `AgentCustomToolUse` event is not permission to run. A Claude Managed Agents (beta) client should refuse such a call, and likewise one whose value is something other than `Allow`, `Ask` or `Deny`. Rust code can catch both cases in a final match arm and return an error. Returning ends the client's loop, while the session stays open.

```rust
// Last arm of `match &call.evaluated_permission`
other => {
    let problem = format!("Not running {}: its permission is {other:?}", call.id);
    return Err(anthropic::Error::other(problem));
}
```